A new create request is the only way to change a create-only or fixed field of a Claude API message thread (beta). Create-only fields are `system` and `tools`, and fixed fields include `model` and `tool_choice`. Send the full conversation with the new values and continue from the new response `id`. In this Python example, `history` is your own copy of every message:

```python
client = anthropic.Anthropic()

restarted = client.beta.messages.create(
    model="claude-sonnet-5-6",
    max_tokens=1024,
    system="You are a support agent for Acme. Reply in Spanish.",
    messages=history,
    thread={"type": "create"},
    betas=["message-threads-2026-08-12"],
)
```

If `system` or `tools` changed on a model with preserved thinking, omit earlier `thinking` and `redacted_thinking` blocks.